Scheduling meetings and choosing which proposals take priority inside the Model Context Protocol (MCP) SDK Working Group are autonomous decisions of the WG Leads. Widening what the group covers works differently and cannot happen without approval from the Core Maintainers. The Lead role is held, on an ongoing term, by Anthropic's Felix Weinberger, whose GitHub handle is @felixweinberger.